**Q: If a Claude model is marked "retired", is it gone everywhere? We have older code built around Sonnet 4.5 and Opus 4.1.**

A retired Claude model may still be available on other cloud platforms, and both of yours are. The exceptions are specific to each model:

- Claude Opus 4.1 remains on Claude Models on Google Cloud (Google managed) and on Bedrock.
- Claude Opus 4 remains on Claude Models on Google Cloud (Google managed).
- Claude Sonnet 4 remains on Claude Models on Google Cloud (Google managed).
- Claude Sonnet 4.5 remains on Amazon Bedrock (bedrock-runtime).

For your pair, Sonnet 4.5 is limited to Amazon Bedrock (bedrock-runtime), while Opus 4.1 has both a Google Cloud and a Bedrock option. These are partner-operated platforms, where the cloud provider invoices you.